The help widget of a French budgeting app must reply in French even when someone types in English. Its developer has been gluing "(répondez en français)" onto the end of every user message in her Python backend.

Claude's Messages API has a better place for that rule: the `system` parameter, which carries the system prompt. It is the most reliable spot for a language instruction because it stays stable over all turns. With the Python SDK and Claude Opus 5.6:

```python
client = anthropic.Anthropic()

message = client.messages.create(
    model="claude-opus-5-6",
    max_tokens=1024,
    system="Always respond in French, regardless of the language the user writes in.",
    messages=[{"role": "user", "content": "How do I reset my password?"}],
)

print(message.content)
```

The user's English question passes through unmodified in `messages`, and `system` names French as the reply language. She can delete the suffix code.